**Q: We keep our skills in S3. Can a Claude Managed Agents agent on Amazon Bedrock load them from there? I've already granted bucket access to the role in `execution_identity`.**

It can, but that is the wrong role. The sandbox's execution role, which is not the one in `execution_identity`, must be able to list and read the folder.

Add an `s3_mount` entry to `skills` in the beta Create Agent endpoint. The folder is mounted read-only at `mount_path` each time the session's sandbox starts.

```json
{
  "type": "s3_mount",
  "s3_uri": "s3://example-bucket/skills/",
  "region": "us-east-1",
  "mount_path": "/mnt/skills"
}
```

If S3 folders and files are not turned on for your account, any request that names this entry fails with a 400 error, and you should ask your AWS contact. The agent needs the `read` tool, and the session's runtime must support S3 mounts.